**Q: Our fleet mixes Claude Fable 5, Claude Mythos 5 and Claude Haiku 5.5. Which of them can adjust effort mid-chat without losing the prompt cache?**

Only Claude Haiku 5.5, and only with thinking on. The cache-preserving form is a system message, `{"role": "system", "content": [], "output_config": {"effort": ...}}`, enabled on the Claude API by the beta header `mid-conversation-output-config-2026-07-01`.

Its model list is Claude Fable 5.1 and 5.2, Claude Mythos 5.1 and 5.2, Claude Opus 5, 5.5 and 5.6, Claude Sonnet 5.5 and 5.6, and Claude Haiku 5.5 (thinking on only). Claude Fable 5 and Claude Mythos 5 are not on it, and neither is Claude Opus 4.8, even though all three accept ordinary mid-conversation system messages. On those three, keep effort fixed, because a top-level change invalidates the messages cache.